Tomás keeps Claude Code's chat panel in VS Code squeezed into a thin column, and a mod's pane shows only part of its list there, while his coworker sees the same pane next to the conversation.

The panel's width decides the layout in the VS Code extension. At 800 pixels or wider, panes dock beside the conversation; the `ui.render` hook then receives `e.props.placement` as `'dock'` and `e.viewport.isFullscreen` as `true`. Below that width, panes draw above the prompt box, `placement` is `'inline'`, and 12 rows are visible before the pane scrolls.

Tomás can widen the panel, or the mod's author can draw a shorter list for the narrow case:

```javascript
const compact = e.props.placement === 'inline'
```